`/v1/agents`, `/v1/sessions` and `/v1/environments` are the endpoints covered by the data handling status of Claude Managed Agents (beta). That status has two parts. The product is not eligible for Zero Data Retention (ZDR), except for self-hosted Managed Agents under Legacy ZDR. It is also not eligible for HIPAA, which holds for all Managed Agents sub-features.